**Q: Two models touched my request, Claude Fable 5 and then Opus 4.8, so I assumed `usage.input_tokens` would be the two attempts added together. It isn't. What am I looking at?**

In a turn served through server-side fallback, the beta feature (`server-side-fallback-2026-06-01`) that retries classifier-blocked turns on the Claude API and Claude Platform on AWS, the top-level `usage.input_tokens` is counted once for the turn. The top-level `usage.output_tokens` reflects the answer. For example, a Fable 5 attempt with 408 input and 0 output tokens, followed by an Opus 4.8 attempt with 412 input and 264 output tokens, shows top-level values of 412 and 264. To attribute tokens exactly to each model, read `usage.iterations`, which lists usage separately for each attempt.